**Changing seat numbers per tier**

To raise or lower the number of seats in a tier, a Claude for government organization that manages its own billing account does not need to ask a tenant administrator. A Primary Owner types the desired number for each tier and clicks **Save**, and unless the save is refused, the new numbers apply right away. This is done on the Billing page, where **Seats** shows the Primary Owner the account's seat pool.